To stop a tool-using Claude application from receiving an empty summary (a `compaction` block whose `content` is `null`), tell the model outright that tools are off limits while it summarizes. An example of such a prompt:

```text
Summarize the transcript inside <summary></summary> tags. Include relevant information in the summary for continuing the task in the next context window. Do not call any tools while writing this summary; respond with text only.
```

This text goes in `instructions`, a setting of threshold compaction, the Messages API beta feature that automatically summarizes a conversation once it reaches a token trigger.